Amazon Bedrock gives Semgrep a secure way to access Claude within private environments, such as an organization's Amazon Virtual Private Cloud (VPC), according to Anthropic's case study. This matters because Semgrep frequently works with customers in industries that have strict data governance requirements. Co-founder Drew Dennison said security and privacy are non-negotiable for Semgrep and its customers, and that reaching Claude through Amazon Bedrock gives the company the flexibility it needs without compromising on performance.